**Question: We have one repo that needs more careful Claude reviews than the rest. How do I change only that one, and how would I undo it later?**

As an Owner or Claude Ship admin, go to **Organization settings > Claude Ship** on claude.ai and click **Edit** on that repository's row. Select a **Review level** there, such as Deep, the most thorough and most expensive of Code Review's three levels. The level saves as soon as you select it, so there's no confirmation step.

To undo the override, open **Edit** again and select the first option, **Default**. The repository then follows your organization's level. Either change applies to reviews that start afterward.